A university IT engineer runs a lecture-transcription service on a congested campus network, and one failed first connection to Zoom's control channel loses the whole class. He wants it to try again, but not forever.

The Zoom plugin's RTMS (Real-Time Media Streams) bot example handles this with `connectSignalingWithRetry(signalingUrl, sessionKey)`. It calls `connectSignalingSocket`, which opens the signaling WebSocket and performs the handshake, up to `config.connection_max_attempts` times (default 5). Between attempts it waits a fixed `config.connection_retry_delay_ms` (default 5000), so the delay does not grow. It skips the wait after the last attempt:

```javascript
if (attempt < config.connection_max_attempts) {
    const delay = config.connection_retry_delay_ms;
    await sleep(delay);
}
```

When all attempts fail, it throws `Failed to connect signaling WebSocket after ${config.connection_max_attempts} attempts`. The example's customization guide suggests increasing the attempt count for slow or congested networks.